# A walkthrough of the VS Code changes in Claude Code 2.1.325

Version 2.1.325 of Claude Code arrived on November 13, 2026. Following one developer through a morning in the VS Code extension shows what it brought.

Priya opens a project over SSH and signs in. The release added a Console sign-in to the extension that creates no API key, and she picks it. Next she signs in to an MCP server from the panel. For SSH, WSL and container windows, the release added a field for pasting the redirect URL, so she pastes the address there.

After Claude's first reply, a suggested next prompt appears. Version 2.1.325 brought prompt suggestions to VS Code wherever the terminal shows them, and Tab accepts one. A colleague who doesn't want them sets `promptSuggestionEnabled: false` in Claude Code's settings.json.

In a separate terminal session, background tasks have been driving turns while she worked elsewhere. The release made terminal prompt suggestions refresh less often after 8 turns in a row started by background or scheduled tasks. That saves usage until she presses a key or returns to the terminal.

Later a command asks for permission, and "Always allow" does not offer a rule alone. In IDE hosts, as in Desktop and SDK hosts, the release limited that offer to cases where saving the rule would allow the command again. One consequence is that a scheduled task which relied on such a rule can end up waiting for her.